Ben's token tally for a file-analysis agent looks inflated whenever Claude reads several files at once. His code simply adds up the counts from every assistant message it receives.

The cause is how the Claude Agent SDK reports multi-tool turns. When Claude uses multiple tools in one turn, all assistant messages in that turn share the same ID and the same usage, so four such messages represent one set of tokens. Code that sums per-step tokens has to deduplicate by message ID. In TypeScript:

```typescript
const seen = new Set<string>();
let inputTokens = 0;
let outputTokens = 0;

// run for each assistant message
if (!seen.has(message.message.id)) {
  seen.add(message.message.id);
  inputTokens += message.message.usage.input_tokens;
  outputTokens += message.message.usage.output_tokens;
}
```

A Python version follows the same logic, keyed on `message.message_id` and reading counts from `message.usage`.